**Can I drop the `mcp_server_id` from a resolved-request activity into `GET /v1/organizations/connectors/{connector_id}`?**

Don't, because that path takes a connector's `id`, and `mcp_server_id` isn't one. On an `admin_connector_request_resolved` activity in the Activity Feed, the field identifies the directory connector that the request was for. Matching on it needs extra care when the decision was made in claude.ai, such as an owner denying a request, since the value can then be an older identifier. Get real connector `id` values from `GET /v1/organizations/connectors` in the Connectors API, which is in beta for Claude Enterprise organizations, requires `anthropic-beta: ce-connectors-2026-09-16`, and is unavailable with HIPAA readiness enabled.